**Limiting a custom connector's products and tools (Claude for Government)**

A server behind a custom connector may offer tools that an agency does not want Claude to use, and the connector may belong in just one product, such as Claude Desktop. Claude for Government handles the first case with Tool policy, where the administrator turns off individual tools, and the second with Apply to, which picks the receiving products. Whatever tools stay on, Claude asks the member before using one.